**From ten minutes to thirty seconds for a whole Java application**

A web service whose callers will not wait long may find 10 minutes too generous, yet that is the time the Anthropic Java SDK allows a non-streaming Claude API request by default. To shorten the limit everywhere, the service changes it at the point where the client is constructed, using the builder's `timeout` method. Every call from the resulting client then uses the new default, and streams that outlast it are ended too.

```java
AnthropicClient client = AnthropicOkHttpClient.builder()
    .fromEnv()
    .timeout(Duration.ofSeconds(30))
    .build();
```